A two-person startup has an app running on a laptop and needs to get it onto Amazon Web Services before a pilot customer signs up. Neither founder has run anything in production on AWS, and they want help that covers the whole path, from describing the servers through keeping the app running.

AWS Core fits that need. It is a plugin listed in the Claude plugin marketplace, and its listing describes its purpose as "Build, deploy, and operate applications on AWS." The plugin provides skills in three areas: authoring infrastructure-as-code, using core AWS services, and completing common tasks. Those areas line up with what the founders face, since they must define their infrastructure, work with the services and handle routine jobs afterward. They can find the plugin at claude.com/marketplace/plugins/aws-core, where the listing offers install options and a link to view the plugin's source.